The performance-report skill, part of the marketing plugin in Anthropic's knowledge-work-plugins GitHub repository, gives Claude an eight-part structure for a marketing performance report. Its eighth and last part is titled "Next Period Focus". Under that heading Claude is told to list three things: the top 3 priorities for the upcoming period, the tests or experiments to run, and targets for key metrics.